**I ran a dreaming session to tidy up a messy memory store, expecting it to be cleaned in place. The store looks untouched. Did it fail?**

An unchanged original is expected. In Claude Managed Agents, where memory stores are in beta, a dreaming session consolidates fragmented content and puts the result in a separate new output store. It doesn't modify the store it started from.

Two steps remain for you. First, switch your sessions over to the output store. Then archive or delete the original. Archiving leaves it read-only and unattachable to new sessions, with no way to unarchive, while deleting permanently removes it with all its memories and versions. Dreaming is one way to condense content before a store reaches its 10,000-memory limit.